Nadia runs a two-lawyer privacy boutique and has lost track of how many engagements are open and which one her assistant is currently working in. She uses the privacy-legal plugin from Anthropic's claude-for-legal GitHub repository, which keeps each engagement in its own matter workspace, so she types:

```
/privacy-legal:matter-workspace list
```

The subcommand enumerates every `matters/*/matter.md` file and reads each file's front-matter or first few lines to pull out the status. It prints a table with six columns: Slug, Client, Matter type, Status, Opened and Active. A slug is the short lowercase, hyphenated name of a matter. The matter that is currently active is marked with `*`. If any matters sit in `_archived/*`, they appear under a separate "Archived" heading rather than mixed in with the open ones.